`pandadoc-signing-velocity` is the skill in the PandaDoc plugin for Claude that builds a signing pipeline report. The report contains status counts, the average time to sign, the value in flight, and the documents that are stuck. Its Claude marketplace listing notes that these figures are computed client-side and that the sample size and method are stated with them.